**CMEK status says `suspended`. Did our key fail validation?**

No, that status concerns Anthropic's approval and not a validation result. For Google-managed data controls, the beta Claude API settings for Claude on Google Cloud's Agent Platform, a region's customer-managed encryption key (CMEK) status is `suspended` when Anthropic has withdrawn or paused its approval of customer-managed keys for the user profile. As a result, the region does not apply the control. A validation problem is reported differently: `failed` means the region stopped retrying before the key passed, and it comes with an `error` string. The `suspended` status carries only `type` and `effective_external_key_id`.